`success` from `POST /v1/organizations/external_keys/{external_key_id}/validate` in the Claude Platform Admin API covers one workspace at most. Your key management service (KMS) might still refuse the customer-managed encryption key for other workspaces, as with an AWS key policy that lists workspaces. To check them all after an encryption key event from organization webhooks (beta):

1. List workspaces with `include_default=true`.
2. Keep those whose `external_key_id` is the key's ID.
3. Send a Messages API request in each, using an API key that can act in that workspace.